**Exercise with solution: repair the meeting-minutes schema**

*Problem.* A developer uses JSON outputs, the Claude API structured outputs mode that makes a response follow a JSON schema, to digest meeting minutes. The schema and its symptoms are these:

- `next_meeting_date`: required string, `null` not allowed. A date appears even when the minutes schedule nothing.
- `decisions`: array whose items hold `title` and then `note`, a long passage of free text. Only one decision comes back.
- `votes`: object with no keys listed, meant to map attendee names to choices. It returns as `{}`.
- After a teammate adds a keyword from an in-house validator, the API answers 400.

Propose one schema change for each.

*Solution.*

1. The invented date comes from an input that lacks a value for a property that cannot be `null`. Keep `next_meeting_date` required and permit `null`.
2. A long free-text property in last position can end an array after item one. Mark `note` required, allow `null` because some decisions have no note, and place a brief required property such as `owner` after it.
3. An empty object calls for listing the object's keys. Attendee names change from meeting to meeting and are not known ahead of time, so `votes` becomes an array whose items each carry a name and a choice.
4. For the 400, delete any nonstandard keyword that the error message names, along with any unsupported features. Where the trouble is an unsupported constraint, most SDK helpers can transform the schema.